Designing tasks for an MCP server evaluation that are reasonable and realistic but very challenging takes repeated study before any tool is called. The author lists the server's tools, reads their input/output schemas, docstrings and descriptions, and holds off on invoking them. That inspection and the earlier reading of the target API's documentation are then iterated several times while thinking about what kinds of tasks to create. Anthropic's mcp-builder skill, in the anthropics/skills repository, names these stages in its evaluation guide as step 2, Tool Inspection, and step 3, Developing Understanding.